Before submitting a search-heavy job to the Message Batches API, a team may want to know how much web searching its organization is allowed and how to get more. The current web search rate limit is visible in the Claude Console, and a request for a higher one goes to sales. Both the lookup and the sales contact start in one place: the Rate limits page at platform.claude.com/spending/rate-limits.